Sam maintains a recipe website alone. After each code change he clicks through the site from memory, and he never checks quite the same things twice. Last month a visitor found a broken button that he had overlooked.

QA testing with Claude's computer use addresses both problems. Computer use lets Claude operate a desktop and browser itself, taking screenshots, clicking and typing. Its key advantage for testing is twofold: Claude can catch issues that manual testing might miss, and it can run the same tests consistently every time the code changes.

Sam writes his checks down as specific test cases and gives the same list to Claude after each change, in an isolated environment. Claude documents what passed or failed. Sam still reviews the findings and verifies the important results manually.